`SDKPermissionDeniedMessage`, the TypeScript Agent SDK's `"permission_denied"` system event for tool calls denied without an interactive prompt, skips any denial decided on the `PreToolUse` hook path. The exclusion has two cases: the hook denied the call itself, or a deny rule overrode the hook's allow or ask decision. It applies in every configuration, whether the run uses `canUseTool`, `permissionPromptToolName`, `permissionPrompts: 'none'` or none of them.